A knitting pattern resizer on Claude Opus 4.6 (`claude-opus-4-6`) sends `thinking: {"type": "enabled", "budget_tokens": 6000}`. Its developer wrote a test that measures the reasoning text in each response and compares it with 6,000. The text is much shorter, so he suspects that the setting is ignored.

The test measures the wrong thing. This request uses manual extended thinking, the legacy mechanism of the Claude Messages API, and `budget_tokens` applies to the full thinking. What Claude Opus 4.6 returns in the `thinking` block by default is a summary, so its length can't be checked against the budget.

The number is also a target for how many tokens Claude uses for thinking, not a strict cap. His code shouldn't treat 6,000 as an exact amount or a hard ceiling. On Claude 4.7 and later models, this form of request returns a 400 error.